**Listing or changing output styles from the Claude Code prompt**

To see which output styles Claude Code offers, or to move to a different one from inside a session, use `/output-style`. Its form is `/output-style [style]`, where the bracketed part is optional. A user who wants the `concise` style types `/output-style concise`. Check your version first if the command is missing, because Claude Code needs to be at v2.1.269 or newer for it to work.